**`pluginId` and `isOfficial` on `next.origin`**

`pluginId` is a field that Claude Code 2.1.333 (November 30, 2026) added to `next.origin` on a mod's own `$` calls, along with `isOfficial` where it applies. A mod is plugin code that extends Claude Code. The change came with a warning for authors: mod tests that compare that origin exactly need the new fields.